An orchestrator that needs to know whether the hosted research agent is alive can send a GET request to the container on port 8000 and look for a 200 response whose body is `{"status": "ok"}`. In Anthropic's claude-cookbooks hosting example, found in `claude_agent_sdk/hosting/`, the agent image provides this liveness check at the path `/health`.

```
Port: 8000
GET  /health
```